**First week with the Anthropic SDK here! I've got a long document in a string and want `claude-opus-5-6` to summarize it, and I'll be asking more about the same text afterwards. How should the call look in TypeScript?**

Put the document in `system`, put your request in `messages`, and add a top-level `cache_control` so that the Claude API applies automatic prompt caching:

```typescript
import Anthropic from "@anthropic-ai/sdk";

const client = new Anthropic();

const response = await client.messages.create({
  model: "claude-opus-5-6",
  max_tokens: 16000,
  cache_control: { type: "ephemeral" },
  system: largeDocumentText,
  messages: [{ role: "user", content: "Summarize the key points" }],
});
```

`largeDocumentText` holds your document, for example 50KB of context. Automatic caching stores the last cacheable block of the request. This first call is billed at full cost, and follow-up requests that repeat the context are cheaper for the cached portion.